**Troubleshooting Claude Platform after the mid-December 2026 changes**

**Calls to the Claude API from a Managed Agents sandbox began failing.**
Check whether the Claude Managed Agents cloud sandbox uses `limited` network access. From December 15, 2026, the Claude API rejects more calls from such sandboxes, including calls made with another organization's API key or token. The errors arrive in stages, so the same call may fail in one sandbox while it still succeeds in another.

**A tracing dashboard lost the token counts for compactions.**
API tracing covers compactions in Managed Agents sessions, and a compaction's model and token usage now appear on the spans for its model requests. Point the query at those spans and away from `anthropic.compaction`.

**`terraform plan` stops after an upgrade of the Anthropic Terraform provider.**
The release noted on December 15, 2026 has breaking changes that make some arguments and attributes objects. A string assigned to one of them halts the plan. Inspect comparisons too: testing such an object against a string passes without an error, yet it can cause resources to be changed, destroyed, or created.

**A plugin scan check no longer fires.**
In the Plugins API for Claude Enterprise organizations, the spelling of `content_scan.reason` depends on the `ce-plugins-2026-09-01` beta header. Requests lacking it receive underscores, as in `credential_exposure`. SDK and `ant` CLI releases that send it receive hyphens, as in `credential-exposure`. Find out which form your client gets and fix the comparison.